On Amazon Bedrock, the Claude model in use decides whether an API version upgrade is an option. An application calling a model older than Claude 4.7 stays on its current API version. One that calls Claude 4.7 or a later model can adopt the newest Claude API version, which is `2026-10-21`.